SDK auth, short for SDK authentication, is the second step of the Join Meeting Pattern, an Electron Meeting SDK example in the partner-built Zoom plugin of Anthropic's knowledge-work-plugins repository. The step reads "Ensure SDK auth completed." It comes after the app collects the meeting number, display name and passcode/credential strategy, and it must be satisfied before the third step, in which the app calls the join/start meeting API through the meeting service.